Two items top Yusuf's list as he prepares Model Context Protocol (MCP) servers for a retail chain: certificates that both sides of a connection present, and a way to show users who really published a server. Both feel like security, so he heads for the authorization channel.

Neither belongs to the MCP Authorization Interest Group. Transport security, covering TLS, mTLS, and certificate handling, belongs to the MCP Transports WG (working group). Server identity, provenance, and trust signalling belong to the Server Card / Registry efforts. Yusuf takes the certificate question to the Transports WG and the publisher question to the Server Card WG or the Registry. These groups are related to the Authorization Interest Group; for instance, discovery metadata and trust establishment intersect with how authorization servers and resource servers are located and verified.